`DocumentBlockParam::from_pdf_bytes(bytes)` builds a PDF block from raw bytes in the beta Anthropic Rust SDK for the Claude API, and the SDK performs the base64 encoding. Images have a parallel constructor, `ImageBlockParam::from_bytes`, which also takes a media type. This user message pairs a PNG with a text block:

```rust
MessageParam::user([
    ImageBlockParam::from_bytes(bytes, Base64ImageSourceMediaType::Png).into(),
    ContentBlockParam::text("Describe this picture."),
])
```